An audiobook studio's Python agent starts long mastering jobs and chats with the producer while they run. The loop's `finally` block cancels unfinished jobs so that nothing is left behind. On one afternoon, a nearly complete job was canceled seconds after the API became briefly overloaded.

The cleanup code did its job; the retry setting was too low. The agent uses async tools on the Messages API, where a custom tool call answered with `status: "running"` continues on the application's side across later requests. The SDK client retries 2 times by default. A short overload can use up those retries within seconds, which ends the loop, and `finally` then stops the work that is still running.

Raising the client's retries guards against this. In the Python loop, `max_retries=10` on the client is a suitable setting. A loop written with another SDK needs its client's retries raised as well.